**Keeping extra Claude charges small on a paid plan**

Long chats that drift across topics enlarge the context window, so a fresh chat per topic helps a Pro, Max, or Ultra subscriber pay less. Files needed often belong in project knowledge rather than being re-uploaded. Where a plan has a five-hour session limit, scheduling heavy work around those windows draws on included usage first. A low spending cap at the start, changed later as needed, limits the total. All of these practices reduce spending on usage credits, the pay-as-you-go billing Claude switches to after included limits are used up.